**Three problems and their fixes in Syracuse University's Claude deployment**

Much of what Jeff Rubin, Syracuse University's Chief Digital Officer, told Anthropic in a customer Q&A takes the form of a problem found and then addressed. Three cases show who supplied the fix each time.

The first fix came from the vendor. Syracuse had no way to set individual spending limits for Claude Code, so Rubin's team told Anthropic it needed help with quotas at enterprise scale. By his account, the university joined a beta program within a week and put it in place immediately.

The second came from colleagues and from Rubin himself. His initial Claude-based practice exam had 20 multiple-choice questions, and students' scores rose maybe a point above average. School of Education experts explained that the format did not test recall and let students click through without real engagement. With Claude's help he changed the format: students now receive a term and type its definition, and Claude, whose model version Rubin did not specify, grades the answer using the words he spoke in class, noting what was correct and what could be stronger. On the real exam, he reported, scores were 12 points above any previous result. He placed the original fault in his use of the tool and not in the tool.

The third was a new system. Keyword class search matched "AI" to painting classes because the word contains those two letters, and it gave students no way to ask what should follow their past classes and internship. Syracuse's answer was Clementine, a natural-language class search. Rubin said it helps ensure students choose classes aligned to their intended careers, with information tailored to the individual in place of a context-free list of course numbers.